Telling a counterparty that it has breached a contract and what it must do to fix the breach takes seven parts in Anthropic's claude-for-legal repository. The letter identifies the contract by effective date and parties, explains the allegedly breached section in plain language, and gives the facts, dates and evidence of the breach. It specifies the cure and a cure period drawn from the contract or a reasonable one, then lists termination, damages and specific contract remedies as consequences of not curing. Preservation of rights and a signature block end it. The litigation-legal plugin's `/demand-draft` skill calls this its breach/cure notice skeleton, a fallback when no seed doc exists.